An operations engineer looks after a nightly job that uses Claude to summarize support tickets for a furniture retailer. The job runs on an older Python interpreter with a 0.x release of the Anthropic Python SDK, and he has scheduled the jump to 1.x as a five-minute version bump.

The upgrade needs more checking than that. Moving the Anthropic Python SDK from 0.x to 1.x involves breaking changes and a new minimum Python version. `MIGRATION.md` in the SDK repository, at `https://github.com/anthropics/anthropic-sdk-python/blob/main/MIGRATION.md`, supplies three things:

1. the breaking changes, each with before/after code
2. the new minimum Python version
3. the upgrade command

He should check the job's interpreter against the stated minimum, look through his code for the "before" patterns and rewrite them to the "after" form, and use the upgrade command given in the guide.